**Questions and answers about the OpenAlex connector for Claude**

**What does the connector search?**
It searches OpenAlex, which its Claude marketplace listing describes as a free, open index of the world's scholarly research. The listing counts more than 250 million works and 100 million+ author profiles. Works include datasets, books, preprints and journal articles, and the index also holds the citations between them. Author profiles link to topics, funders, journals and institutions.

**How many tools does it have?**
Fourteen are listed: `analyze_works`, `claim_author_profile`, `find_candidate_works`, `get_entity`, `get_my_account`, `get_work`, `group_works`, `list_citations`, `list_my_curations`, `read_docs`, `resolve_references`, `search_entities`, `search_works` and `submit_curations`.

**Can it catch made-up references?**
According to the listing, a pasted bibliography has each of its references checked against the index. Fabricated citations are flagged, and DOIs are filled in.

**Is it limited to individual papers?**
No. The connector can also profile the output of a topic, a funder or an institution, and it does so in one call.

**What does such a profile show?**
It reports volume by year and type, the open-access share and the share in the top 10% most cited. It also identifies the strongest fields and the top collaborating countries and institutions.